**A Python f-string with XML tags for a Claude prompt**

A Python f-string can hold an XML-structured prompt for Claude Platform, with one pair of XML tags (angle-bracket labels) around each part:

```python
prompt = f"""<instructions>
Summarize the new text of our returns policy in two sentences
for the help center. The old text is there for background.
</instructions>

<old_policy>
{old_policy}
</old_policy>

<new_policy>
{new_policy}
</new_policy>"""
```

The three parts are the instructions, the old policy and the new policy. Before the prompt is sent to Claude, the app replaces `{old_policy}` and `{new_policy}` with the text of the two policies.